A meetup organizer is preparing a slide on who does what in the Model Context Protocol (MCP) project. His draft has two boxes, "people who contribute" and "people in charge", and he suspects that it is too coarse.

The contributor ladder in SEP-2148, created on 2026-01-15, defined six roles. A Contributor is anyone who contributes to MCP. A Member is an established, active contributor. A Maintainer is an area steward with operational responsibility. A Core Maintainer provides technical leadership and protocol stewardship. A Lead Maintainer is the ultimate project authority, a role reserved for founders.

The sixth role, Community Moderator, covers code of conduct enforcement and community health. It is a parallel track, so on his slide it belongs beside the other five and not above them. SEP-2148 is Final and records the design as accepted, which the slide should mention, since later changes are not reflected.